A proposed trademark containing flags, coats of arms, insignia or other specifically prohibited elements raises the prohibited matter bar. Invoking a specific identifiable person or institution raises false connection, the bar against falsely suggesting a link to a person, institution or national symbol. Reading as a last name to the relevant consumer raises the "primarily merely a surname" bar. Those are the flag conditions given for these three intrinsic problems in the knockout table of `/clearance`, a skill in the ip-legal plugin of Anthropic's claude-for-legal repository.